Years as an office IT administrator taught Luis that shared logins, weak passwords and unmanaged phones cause plenty of trouble. Now that he uses Claude Code through his personal Claude Max account for weekend projects, he wants to know how Anthropic handles those same risks.

Anthropic's system security measures for consumer users' data address each one. Remote access is secured and requires multi-factor authentication, meaning more than one proof of identity. Strict password policies apply, along with unique login credentials. Mobile device management policies are in place as well. These measures protect data from consumer products such as Claude Free, Pro and Max, and from Claude Code when accounts on those plans use it, which is Luis's setup. Anthropic lists them as part of a larger, non-exhaustive set.